**Q: Our repo has guidelines that only matter for one directory. In Claude Code, can I make them load just when Claude is working in there, instead of putting them in CLAUDE.md?**

Put them in a file under `.claude/rules/` and give it `paths` frontmatter. A rule with `paths` loads only when Claude works with matching files, which saves context and keeps CLAUDE.md focused.

Rules sit between the other two places for instructions. CLAUDE.md covers the whole project and loads every session. Rules load every session or when matching files are opened, can be scoped to file paths, and are best for language-specific or directory-specific guidelines. Skills are task-specific and load on demand, when they're invoked or relevant.